Untangling a film festival's screening grid, with overlapping venues and guest availability, calls for more deliberation than the scheduler's usual requests. The developer assumes that the depth dial sits in the `thinking` dictionary next to the other reasoning settings. In the Claude API Python SDK it has its own argument: effort, the level that controls how deeply the model thinks, is passed in `output_config`. The five levels are `low`, `medium`, `high`, `xhigh` and `max`.

```python
response = client.messages.create(
    model="claude-opus-5-6",
    max_tokens=16000,
    thinking={"type": "adaptive", "display": "summarized"},
    output_config={"effort": "high"},
    messages=[{"role": "user", "content": "Fit these 40 films into three venues..."}],
)
```

Here `thinking` selects adaptive mode and asks for a visible summary, while `output_config` raises Claude Opus 5.6 above its default effort of `medium`.